An admin of a Claude organization who looks at what members have uploaded can learn two things about each item: what it is called and its sharing status. The files remain out of the admin's view. Coworkers see even less, since an upload is hidden from them until its creator shares it (sharing exists on Team and Enterprise plans). These visibility rules apply to custom skills, the workflows that users package and upload to Claude themselves.